Marisol runs a four-person landscaping business, and most of her week goes to chasing quotes and remembering which customers are waiting to hear back. She already uses Claude and wonders whether there is something she can add to it that is aimed at a company her size.

Bigin by Zoho CRM is listed in the Claude marketplace as a connector that can be added to Claude. Its listing states its purpose in one line: "Simplify sales and customer management for small businesses". That matches Marisol's situation, since her firm is small and her trouble is with sales and customers. To set it up, she would go to the listing at https://claude.com/marketplace/plugins/bigin-zohomcp-com and select "Add to Claude", a link that opens in a new tab.